# Launch checklist for a browser agent with gated members

Work through this list before shipping a Claude agent on the beta browser toolset (Python or TypeScript SDK) with the `javascript_exec` and `file_upload` members enabled. The sample is Python. `MyBrowser` is your driver class, `url_policy` checks URLs in `navigate` calls, and `make_confirm()` is your factory for the `confirm` callable that approves or refuses each call.

```python
from anthropic.tools.browser import BetaLocalFilePolicy

browser = MyBrowser(
    backend,
    configs={"javascript_exec": {"enabled": True}, "file_upload": {"enabled": True}},
    confirm=make_confirm(),
    url_policy=url_policy,
    file_policy=BetaLocalFilePolicy(
        upload_roots=["/task/uploads"],
        download_dir="/task/downloads",
        expose_download_paths=False,
    ),
)
```

- **The driver implements both members.** It is also constructed with a `file_policy` (`filePolicy` in TypeScript), which `file_upload` needs. `BetaLocalFilePolicy` protects only a browser that shares the SDK process's filesystem.
- **Egress is restricted.** Outbound connections from the browser reach only the hosts the task needs. Without such rules, keep `javascript_exec` disabled, because a script can send the page's content to any reachable address.
- **`javascript:` URLs are refused.** Such a URL in `navigate` runs script in the current page even with `javascript_exec` off. A `confirm` that gates only the two members sees a plain `navigate` and approves it, so the driver must refuse the URL. Anthropic's example URL policy rejects it before `confirm` runs.
- **Stored approvals are narrow.** The callable passes ungated members, asks a person about gated ones, and keys its `granted` set on member name, page URL and exact input.
- **Tabs without a web origin always prompt.** That means a tab with no URL, or one whose scheme is neither `http` nor `https`.
- **Approvals aren't shared.** The factory (`makeConfirm()` in TypeScript) returns a callable holding no approvals. Call it once for each toolset, and build a toolset for each user.